**Q: Claude Code only guards files with well-known names like `.mcp.json`, correct? My custom config passed via `--mcp-config` should be freely editable.**

Not correct. Any file you passed to `--settings`, `--mcp-config`, or `--agents` when you started the session is a protected file. Writes to it follow the protected-path rule of your permission mode: prompted in `default` and `acceptEdits`, routed to the classifier in `auto`, denied in `dontAsk`, and allowed in `bypassPermissions`.

Claude Code also protects `remote-settings.json`, the stored copy of your organization's server-managed settings, along with the signature, sync, and consent files it keeps with that copy. These are protected in `~/.claude` or in the directory that `CLAUDE_CONFIG_DIR` points to.